**Q: My gateway forwards everything to Amazon Bedrock, so Claude Code automatically trims its requests down to what Bedrock supports, right?**

Only if Claude Code is speaking the Bedrock format to your gateway. What it sends depends on the format on the client side, not on where you forward the traffic. In the Amazon Bedrock format or the format of Google Cloud's Agent Platform (formerly Vertex AI), Claude Code limits itself to the subset of its capabilities that those providers accept. In the Anthropic Messages format, selected by pointing `ANTHROPIC_BASE_URL` at your gateway, Claude Code sends its full capability set, even when the upstream is Bedrock or Agent Platform. Your gateway then has to bridge the difference.